**How to connect Claude to Google Workspace with a custom SAML app**

These steps make Google Workspace the identity provider (IdP) for single sign-on (SSO) to Claude on a Team plan, an Enterprise plan, or a Console organization that has a parent organization. You will work in two windows. The first is the WorkOS setup flow, which opens when you start SSO setup in your Claude organization's settings. It supplies the ACS URL, Entity ID and SCIM credentials, so there is no need to ask Support for them. The second is the Google Admin console.

1. In Google Admin, open Apps → Web and mobile apps → Add app → Add custom SAML app. Name the app "Claude" and click "Next."
2. Download the IdP metadata XML, upload it in the WorkOS flow when that flow asks for it, and click "Next" in Google Admin.
3. For the service provider details, copy in the ACS URL and Entity ID from the WorkOS flow. Choose EMAIL as the Name ID format and Basic Information > Primary email as the Name ID, then click "Next."
4. At Attribute mapping, pair the Google Directory attribute Primary email with the app attribute `email`, and click "Finish."
5. Open "User access" in the app's settings, enable the app for the Organizational Units or groups that should reach Claude, and click "Save."

Finish by testing. Ask one user to log in through SSO and confirm that they arrive in your organization's workspace. If you also enabled SCIM auto-provisioning, which only Enterprise plans and eligible Console organizations have, check that the provisioned people show up in the organization's member list.